Create a plugin is verified after a failure by sending the same create request a second time. This works in the Claude Platform Plugins API because a marketplace normally holds only one plugin with a given name. The reply to the second request therefore shows whether the name is already in use, and that reply is the check for whether the first attempt was stored. Use it after a `5xx` or a lost response, but not after `registration_pending`, where the plugin is known to exist.